Some Bedrock settings in Claude Desktop on 3P stay inactive until the user approves them, but only when they arrive from a bootstrap server whose address was not set by machine-scoped device management. An administrator can override that default behavior with `trustBootstrapDelivery`. No approval step exists for the same settings when they come from the Enterprise Admin Console, the local configuration file or an MDM profile. Keys that follow this rule are labeled consent required, and they include `inferenceBedrockSsoStartUrl`, `inferenceBedrockSsoRegion`, `inferenceBedrockSsoAccountId` and `inferenceBedrockBaseUrl`.